**Not sure which release you run?**

Operators who have lost track of their running version of self-hosted Claude Managed Agents can read it from the file name of the archive used for the install. Any number below 0.20.0 means the deployment should be upgraded. The size of the gap doesn't add installs: intermediate releases are skipped, on Kubernetes as well as on Docker Compose, and the deployment lands directly on release 0.20.0.